Editing a cloud environment's setup script now happens in a Bash editor with colors, line numbers and a Copy button, placed in the setup script box of cloud environment settings. Choosing an effort level for a routine that runs in the cloud is done from the model picker while creating or editing that routine. Both features were added for cloud sessions in Claude Code 2.1.312.